After Ravi added monitoring settings to his TypeScript agent, which uses the Claude Agent SDK to maintain a marketing site, the API key he had set in his shell was no longer being passed along. He had handed over only the new variables.

In TypeScript, `options.env` replaces the inherited environment entirely. The working pattern for OpenTelemetry export spreads `process.env` first, keeping `PATH`, `ANTHROPIC_API_KEY`, and other variables, and then adds the telemetry settings. `CLAUDE_CODE_ENHANCED_TELEMETRY_BETA` is needed only for traces, which are in beta.

```typescript
import { query } from "@anthropic-ai/claude-agent-sdk";

const otelEnv = {
  CLAUDE_CODE_ENABLE_TELEMETRY: "1",
  CLAUDE_CODE_ENHANCED_TELEMETRY_BETA: "1",
  OTEL_TRACES_EXPORTER: "otlp",
  OTEL_METRICS_EXPORTER: "otlp",
  OTEL_LOGS_EXPORTER: "otlp",
  OTEL_EXPORTER_OTLP_PROTOCOL: "http/protobuf",
  OTEL_EXPORTER_OTLP_ENDPOINT: "https://collector.example.com:4318",
  OTEL_EXPORTER_OTLP_HEADERS: "Authorization=Bearer your-token",
};

for await (const message of query({
  prompt: "List the files in this directory",
  options: { env: { ...process.env, ...otelEnv } },
})) {
  console.log(message);
}
```